Every November, a ski resort swaps its concierge bot's summer instructions for winter ones. The Go engineer writing a helper for the swap has three values in hand, an identifier, a revision number and the new text, and is unsure which argument takes which.

The bot is a Claude Managed Agents agent, and the Anthropic Go SDK splits the values in `client.Beta.Agents.Update` this way. The agent ID is a positional argument that comes right after `ctx`. The struct `anthropic.BetaAgentUpdateParams` carries the rest: `Version`, set to the existing `agent.Version` and wrapped with `anthropic.Int`, and changed fields such as `System`, wrapped with `anthropic.String`.

```go
updatedAgent, err := client.Beta.Agents.Update(ctx, agent.ID, anthropic.BetaAgentUpdateParams{
    Version: anthropic.Int(agent.Version),
    System:  anthropic.String("You help guests with lifts, rentals and lessons."),
})
if err != nil {
    panic(err)
}
```

The `Version` going in is the existing number. Because this update changes the agent, it creates a new version, reported in `updatedAgent.Version`.